**Q: I run a plugin marketplace for Claude Code. Can a plugin get suggested as soon as someone opens a session, before they type anything?**

Yes, through the `cwd` signal only. A plugin entry in `marketplace.json` can carry a `relevance` object whose `signals` are patterns that Claude Code tests against the current session. `cwd` holds glob patterns for the working directory, and it is the only signal that can match at session start, before the user sends a first message. The other four signals, `cli`, `hosts`, `filesRead` and `manifestDeps`, can't match that early.

```json
"relevance": {
  "signals": { "cwd": ["infra"] }
}
```

A `cwd` match shows a one-line session-start notification, provided the plugin isn't already installed and an administrator has allowlisted the marketplace in managed settings.